A command-line tutor for C programmers, written in Python, sometimes prints the word "None" where an answer should be. It happens when the Claude API returns a refusal, the response sent when a safety classifier declines a request, and the refusal's `explanation` is null.

This Python SDK pattern handles the case:

```python
client = anthropic.Anthropic()

response = client.messages.create(
    model="claude-opus-5-6",
    max_tokens=1024,
    messages=[
        {
            "role": "user",
            "content": "How do I prevent buffer overflows in C?",
        }
    ],
)

if response.stop_reason == "refusal":
    details = response.stop_details
    explanation = details.explanation if details else None
    print(explanation or "This request was declined.")
else:
    for block in response.content:
        if block.type == "text":
            print(block.text)
```

Two guards do the work. The `if details else None` expression covers a missing `stop_details`, and `or "This request was declined."` supplies wording when the explanation is null. For any other stop reason, the loop goes through `response.content` and prints `block.text` only from blocks whose type is `"text"`.